**Sonnet is the fastest Claude model, right? Or is that Haiku?**

It's Haiku. Claude Haiku 5.5 (`claude-haiku-5-5`) is the fastest Claude model, and it suits high-volume, latency-sensitive tasks. The confusion is understandable, because speed is part of Sonnet's description too: Claude Sonnet 5.6 (`claude-sonnet-5-6`) has the best combination of speed and intelligence, and it is aimed at everyday tasks. Choose by what matters most in your workload. When you send large numbers of requests and response time is the main concern, Claude Haiku 5.5 is the fit. For ordinary day-to-day work where you want both quickness and intelligence, go with Claude Sonnet 5.6.